`/client-comms-log`, in the legal-clinic plugin of Anthropic's anthropics/claude-for-legal repository, is designed to be light. It divides the work simply: the student writes a two-sentence entry after every client contact, and the skill formats that entry and appends it to the case's log. Because the skill is case-scoped, working on one case at a time, it does not heavily read the plugin's configuration file at `~/.claude/plugins/config/claude-for-legal/legal-clinic/CLAUDE.md`.